**Decision guide: where Brand Voice discovery should start**

The Brand Voice plugin, built by Tribe AI for Claude Cowork, has a discover-brand skill that locates a company's brand materials. The skill's reference file `search-strategies.md` supplies query patterns and tips per platform, including Notion, Atlassian Confluence, Box, Google Drive, Microsoft 365 and Slack. Its guidance suggests a starting point for each setup below.

**If the company uses Notion,** begin there. The file labels Notion the primary discovery engine because Notion AI Search federates, meaning that it returns results from connected Google Drive, SharePoint, OneDrive, Slack, Jira and Teams sources. That reach makes it the most valuable single search endpoint.

**If documentation lives in Confluence,** as official brand documentation often does at enterprises, search at three levels. Spaces come up under the names "Marketing", "Brand", "Communications" or "Sales Enablement", or the labels "brand", "style-guide" or "guidelines". Pages respond to queries like "content standards" or "voice and tone guidelines". Templates cover email, proposals and presentations.

**If the company keeps files in Box,** expect that it often contains the "source of truth" guides in PDF or Word form. Try folders named "Brand Kit", "Style Guide", "Brand Guidelines", "Marketing Assets" or "Sales Collateral", and documents matching "brand standards", "messaging document" or "brand guide".

**If the company runs Microsoft 365,** go first to the marketing or communications SharePoint sites, which the file names as the most common location for brand docs. Their document libraries are the place to search for PDF brand guides and PowerPoint brand decks, using "brand book", "brand guide" or "editorial guidelines". SharePoint metadata helps find brand-tagged content.